"Features of Claude" is the section of the Claude Academy course "Building with the Claude API" that follows "RAG and Agentic Search". Its eight lessons are Extended thinking, Image support, PDF support, Citations, Prompt caching, Rules of prompt caching, Prompt caching in action, and Code execution and the Files API. A quiz on features of Claude comes at the end.